# Decision guide: which certificate does the self-hosted Agent Proxy need here?

The Claude Code self-hosted Agent Proxy deals with certificates on three different connections. Identify the connection first, then pick the file or trust store.

**A session reaches a host through the proxy.** The interception certificate authority (CA) is responsible. The proxy signs a certificate with it for each host that a session reaches, so sessions trust this CA's certificate, not its key. Supply a single PEM file, named by `SELF_HOSTED_AGENT_PROXY_CA_FILE`, with the CA certificate and its unencrypted RSA private key of 2048 bits or more. The certificate needs `basicConstraints=critical,CA:TRUE`, permission to sign certificates, and a subject key identifier.

**A runner connects to the proxy's listener.** This calls for the listener certificate and key, both PEM files. The serving CA signs the certificate and must itself be a CA (`basicConstraints=critical,CA:TRUE`) that allows certificate signing. The certificate allows `serverAuth` and carries every address that runners connect to as a `DNS:` or `IP:` subject alternative name. Skip these files when the listener is on a loopback IP address or sits behind a TLS terminator.

**The proxy connects to the Anthropic API or to a host that a session calls.** Verification uses the trusted certificates of the proxy's machine, and the proxy also honors `SSL_CERT_FILE` and `SSL_CERT_DIR`. A minimal container image has to include CA certificates. When a host uses a private CA, add that CA's certificate to the machine's trust store, or to the image's trust store for a pod, and restart the proxy.